**Field reference: usage counts affected on November 20, 2026, in the Claude Enterprise Analytics API**

These fields were affected when the API redefined a session for chats in Chat and Cowork unified. In List User Activity, `chat` and `sessions` are the two objects within `chat_cowork_unified_metrics`.

*List User Activity*

- `message_count`: A message went to `chat` if it came before the session started and to `sessions` if it came after. Either object's figure could go up or down.
- `connectors_used_count` and `distinct_connectors_used_count`: Most chats divided these the way they divided messages. The sum over both objects could rise or fall for each field.
- `action_count` and `file_edit_count`: Tool actions and file edits were counted in `sessions` while the session lasted, and both fields could move in either direction.
- Skill and plugin use: It landed in `sessions`, even on days without a session.
- Artifact counts: These could shift between the two objects.
- `distinct_skills_used_count`: In chats that the change had reached, the API lacked the names of some skills and plugins that Anthropic did not make. Such skills could be omitted, which could lower the combined total.

*Get Skill Usage*

Spend for those skills could exclude those chats. `estimated_overage_spend` could drop, and `attributed_list_price` could drop or be `null`.

*Get Plugin Usage*

The unnamed plugins could be reported with `third-party` as their `plugin_name`.

*Get Connector Usage*

`individual_auth_distinct_user_count` and `managed_auth_distinct_user_count` could miss some users of the affected chats. A fix announced on November 23, 2026, restored most of those users for most organizations, in data for November 19, 2026 (UTC), and later.

The remaining counts from the connector, skill and plugin usage endpoints could be higher or lower.